Switching to a new computer doesn't have to mean leaving your Claude Desktop data behind on Claude for Government. The old and new machines need the same operating system, so a move from Windows to macOS doesn't qualify, and each needs version 6.6395.0 or later. Your sign-in on both must be to one tenant (your agency's deployment), and your organization has to permit the move. The method is a zip file export and import, and the sign that it's permitted is the **Export…** button under **Settings > Import & export**.